**`view` line limit in the memory tool**

The `view` command of the Claude API memory tool, which shows Claude the contents of files stored under `/memories`, has a recommended limit of 999,999 lines. For a file longer than that, your client-side handler should return the error below in its `tool_result` block, with `{path}` replaced by the path that Claude requested.

```text
File {path} exceeds maximum line limit of 999,999 lines.
```